The `/corporate-legal:customize` skill, from the corporate-legal plugin in Anthropic's claude-for-legal repository, treats company name, industry, jurisdictions, practice setting and stage as shared-profile items. Changes to them are written to `~/.claude/plugins/config/claude-for-legal/company-profile.md`, a file shared across all 12 plugins. Claude is told to add the note: "This change affects all 12 plugins — any plugin that reads your jurisdiction footprint now sees [new value]."